A Java application that should call the Claude API over its own HTTP stack, without pulling in OkHttp, can replace the default transport of the Anthropic Java SDK entirely. The build declares `anthropic-java-core` where it previously declared `anthropic-java`. The developer's own transport class is then used to construct the SDK client: `AnthropicClientImpl` for synchronous operations or `AnthropicClientAsyncImpl` for asynchronous ones. The contract that this transport class has to implement is the SDK's `HttpClient` interface.